**Questions about turning off or winding down project sharing in Claude**

These answers concern classic projects on Claude Team and Enterprise plans.

*Who can turn project sharing off, and for whom?*
Owners can disable it for the entire organization. Enterprise plans add the option of disabling it for specific roles.

*What does an affected user see?*
The project's "Share" menu still opens, but it shows "Project sharing is turned off by your administrator". Adding new users or groups is blocked. A user who needs to share a project should contact an admin.

*Does existing access disappear?*
Projects that are already shared stay shared, and the users who have access keep it. Affected users can still change or remove that existing access.

*What happens to public projects?*
A public project is one that everyone in the organization can view and use. When sharing is off for the whole organization, public projects turn private. Anyone whose access came only from a project being public loses it.

*Will re-enabling sharing make them public again?*
No. Those projects remain private after the admin turns sharing back on.

*Is archiving a way to cut off members of a single project?*
No. An archived project keeps its sharing permissions and its member list. Members, permission levels and project knowledge return unchanged when the project is unarchived. Revoking a person's access means removing them in the project's sharing settings, and that can happen either before or after the project is archived.